**The factory argument of `run_session_store_conformance`**

In the Python Claude Agent SDK, `run_session_store_conformance` tests a `SessionStore` adapter (a transcript mirror to external storage) through a factory you pass in. The adapter class serves as that factory when its constructor takes no arguments. An adapter that takes a pre-configured client needs a lambda that constructs the store. The contracts reuse the same session keys, so every store the factory returns must begin with empty storage. Have the lambda provision isolated backing storage per call: a fresh in-memory fake, a unique key prefix, or a new test database.

```python
# make_fresh_client is your own helper returning isolated, empty storage
await run_session_store_conformance(lambda: MyRedisStore(make_fresh_client()))
```